**The `foundry` provider settings**

`foundry` is the `inference.provider` value for Microsoft Foundry on a self-hosted Claude Managed Agents server. It is paired with a nested `resource` key holding the Foundry resource's name, which is the leading part of the hostname `<resource>.services.ai.azure.com`.

```yaml
inference:
  provider: foundry
  foundry:
    resource: my-resource
```

The server takes its Foundry credential from its environment.